Finding out which workspaces an Anthropic OpenTelemetry destination covers, or how it is set up for the traces it receives, means reading its `workspaces` and `traces` attributes. Its human-readable name is in `display_name`, which comes back null if no name was given. Seven further values are available: `id`, `endpoint_url`, `header_names`, `state`, `delivery_health`, `created_at` and `updated_at`. All ten are read-only attributes of the `anthropic_telemetry_destination` data source in Anthropic's Terraform provider.